`POST /v1/user_profiles` is the Claude API endpoint that creates a user profile, the record representing one end customer of a developer's product. Its response is the new user profile, including its `uprof_` ID. All fields in the request are optional, and the end customer doesn't have to be identified in any way. The smallest valid body is an empty JSON object:

```json
{}
```